**Tool-change beta header on Bedrock: which one?**

Send `mid-conversation-tool-changes-2026-07-01`. Amazon Bedrock is not among the platforms for the other header. Mid-conversation tool changes, the beta that lets you offer or withdraw Claude's tools between turns without editing `tools`, have two headers with different coverage:

| Platform | `inline-tools-2026-09-15` | `mid-conversation-tool-changes-2026-07-01` |
| --- | --- | --- |
| Claude API | Yes | Yes |
| Claude Platform on AWS | Yes | Yes |
| Claude Models on Google Cloud (Anthropic managed) | Yes | Yes |
| Microsoft Foundry | Yes | Yes |
| Amazon Bedrock | No | Yes |
| Claude Models on Google Cloud (Google managed) | No | Yes |

On the four platforms that accept both, use `inline-tools-2026-09-15`.